**Hover, mouse selection and side panel colors in Claude Code**

Text selected with the mouse in Claude Code's fullscreen rendering mode gets its background from the custom theme token `selectionBg`. A message that is hovered or expanded gets its background from `userMessageBackgroundHover`. The panel next to the conversation, for example the diff panel or a mod's pane, uses `composerSidebarBackground`. The default renderer uses none of the three, so switch with `/tui fullscreen` to see them. Example theme for `~/.claude/themes/`:

```json
{
  "name": "Fullscreen tint",
  "overrides": {
    "selectionBg": "#475569",
    "composerSidebarBackground": "#111827"
  }
}
```